The founder of a music-practice tracker has used her own product for years under the email address of her Claude account, and her browser stays logged in. She wants proof that a stranger arriving through Claude gets a fresh account.

Her usual setup can't show that. A test of sign-up from your connector, the Signing in with Claude beta feature behind the **Continue with Claude** dialog box, has two conditions on the product side. The product must have no account with the test Claude account's email address, so that the test creates a new one. The browser must also not be logged in to the product. She therefore needs an address that her product doesn't know and a logged-out browser.

When the test is done, she removes the connector from Claude, deletes the account that the test created in her product, and logs out.